A logistics company runs a nightly job that summarizes shipment delays with Claude. The team has already registered its identity provider with Anthropic and created a non-human identity for the job, but nothing yet says which of the provider's tokens may act as that identity.

The missing piece is a federation rule, one of the Workload Identity Federation (WIF) resources on Claude Platform. A federation issuer (`fdis_...`) registers an OIDC identity provider, and a service account (`svac_...`) is the non-human identity that a federated token acts as. The rule, whose ID starts with `fdrl_`, binds the issuer to the service account. When a JWT from that issuer satisfies the rule's match conditions, it can mint a token that acts as the rule's target. The team can create the rule through the Admin API with an `org:admin` OAuth bearer token, under `https://api.anthropic.com/v1/organizations/`.